**Do I have to add new contacts by hand before logging a call?**

*I figured I'd need to create the Salesforce contact myself, then go back and have Claude log the call. Is that the order?*

No manual step is needed there. Claude in Chrome can create the missing Salesforce contact for a meeting attendee and link the call activity to the new record in one step. Tell it what you know and point it to the rest, such as the email signature in the calendar invite:

```
Go ahead and create a contact for Alex at NewCo. His title is Director of Partnerships—you can pull the rest from his email signature in the calendar invite. Then log the activity against that new record.
```

Have Google Calendar and Salesforce logged in within Chrome first.